**Q: Who is Money Forward? I saw the name in a Claude Code customer story and know nothing about them.**

Money Forward is one of Japan's largest cloud-based financial software companies. It was founded in 2012, and its products cover personal finance, accounting, payroll and invoicing. Anthropic's Claude Code case study puts its customer base at more than 17 million individual users and 400,000 businesses. The case study describes the company as evolving from digital transformation to AI transformation, with the goal of becoming Japan's leading back-office AI company. It also covers how Money Forward's engineers adopted Claude Code, Anthropic's coding tool, for development and automation.